`TIME_MATTERS` is the Python constant holding the latency-pressure sentence in the Claude Cookbook notebook "Multi-agent teams under latency pressure and budgets". When `run_team` is called with `latency_pressure=True`, the sentence is appended once to the lead agent's task and once to each helper's brief. The authors experimented with a number of phrases and believe this one gives an acceptable balance between latency and quality. Their notebook uses `claude-fable-5-1` by default; the effect may vary on Claude Opus 5 and earlier models, where it has not been fully tested.

```python
TIME_MATTERS = (
    "\n\nTime matters here: do not spend time that can be avoided, and the earlier a correct "
    "result is obtained, the better."
)
```